**Approving or rejecting a paused tool call in Claude Managed Agents**

Once a tool call pauses for approval, your own code chooses between letting it proceed and refusing it, either by consulting a person or by applying a rule you wrote. If nobody is watching the run, refuse. The verdict, `"allow"` or `"deny"`, goes back through the Python SDK's beta `events.send` method as a `user.tool_confirmation` event referencing the paused event's ID. Here is the unattended case:

```python
client.beta.sessions.events.send(
    session_id=session.id,
    events=[{"type": "user.tool_confirmation", "tool_use_id": event.id, "result": "deny"}],
)
```